**I've signed plenty of CLAs. I assume the one for Claude for Financial Advisors has contributors supply their work as is, with no warranty. Correct?**

Correct, with two exceptions. Under Section 6 of the Claude for Financial Advisors Individual Contributor License Agreement v2.2, the contributor license agreement (CLA) for this Anthropic, PBC project, you provide your Contributions on an "AS IS" basis, without warranties or conditions of any kind, whether express or implied. The disclaimer holds unless applicable law requires otherwise or something different is agreed to in writing. Four kinds of warranty or condition are named: title, non-infringement, merchantability, and fitness for a particular purpose. That list is given "without limitation", so those four are examples and the disclaimer reaches other warranties and conditions as well.